During a live incident, an on-call helper for site-reliability engineers has to change gear. When severity rises, the code rewrites the `system` prompt to demand terse checklists and raises the top-level effort setting for a root-cause question. Those are the moments when engineers can least afford a slower start.

Both changes can restart the Claude API prompt cache, because one edits content already sent and the other alters a request setting. Each has an append-only alternative.

For the new instructions, the code adds a mid-conversation system message to the history and leaves `system` untouched. For the harder question, it uses per-message effort and keeps the top-level effort where it was. The behavior still shifts mid-incident, while the earlier prompt and the request configuration stay as they were sent.